**As I understand it, the Claude for Financial Advisors plugin has no backend of its own and doesn't keep client records. Do I have that right?**

Yes, that matches what Anthropic states in the security policy for anthropics/claude-for-financial-advisors: the plugin "holds no client data and runs no server." Data flows through the third-party connectors, which are listed in the repository's README.md. The README describes the plugin as a set of skills written as plain instructions in Markdown and JSON, and says that when an advisor runs a skill, Claude pulls what it needs from the connected third-party systems. The security policy accordingly covers the repository's skill, agent, and connector definitions, and sends vulnerabilities in the third-party services to their own maintainers.